**What does Millentic actually do, and where does Claude come into it?**

Millentic connects a company's business systems to a data warehouse that belongs to the company. The systems named as examples in the Claude marketplace listing are webshops, ERPs (enterprise resource planning systems) and CRMs (customer relationship management systems). The Millentic connector listed in that marketplace is the piece that brings the data into Claude. So there are two links in the chain: Millentic joins the operational systems to your own warehouse, and the connector makes that data available inside Claude.